**Showing the picture instead of describing it**

Network technician Ansel has been typing out long descriptions of a wiring diagram for his team's assistant, which runs on the Claude Agent SDK. He would prefer to send `diagram.png` itself.

Streaming input supports images. The message's `content` becomes an array holding a text block and an image block, and the image travels as a base64 string. In TypeScript, with `readFile` from `node:fs/promises`, the prompt generator yields this:

```typescript
const image = await readFile("diagram.png");
yield {
  type: "user",
  message: {
    role: "user",
    content: [
      { type: "text", text: "Describe this image in one sentence." },
      {
        type: "image",
        source: {
          type: "base64",
          media_type: "image/png",
          data: image.toString("base64"),
        },
      },
    ],
  },
  parent_tool_use_id: null,
};
```

Python uses the same two blocks inside a user message dict, yielded from an async generator passed to `client.query()`. The data comes from `base64.b64encode(Path("diagram.png").read_bytes()).decode()`.